A communications director who spent years editing reporters asks her engineer who does what when two AI systems refine a press release together. The engineer points to the evaluator-optimizer pattern in Anthropic's "Building Effective AI Agents" guide, which works through structured feedback loops with two roles. The generator creates the initial response and incorporates feedback for successive improvements. The evaluator assesses the content against predefined criteria and provides actionable guidance. The guide says this resembles writer-editor collaboration, with specific suggestions incorporated in revised drafts. For her releases, the team would set the criteria in advance, the evaluator would measure each draft against them and say what to change, and the generator would work those suggestions into the next version.